**`--include-nits` and `--include-pre-existing` for `/code-review`**

`--include-nits` and `--include-pre-existing` are flags for Claude Code's `/code-review` command that show minor findings. They matter because of a change in Claude Code 2.1.352 (December 17, 2026), which made `/code-review` look for missed bugs and hide minor findings. That change applied in `claude -p` and in VS Code, on Opus 5.5 and Fable, at effort levels below max.

```
/code-review --include-nits
/code-review --include-pre-existing
```